A mid-conversation system message is a message with `role: "system"` placed inside `messages` on the Claude API. It delivers new instructions without an edit to the top-level `system` field, so the cached prefix survives. Two related append-only forms exist: `tool_addition` / `tool_removal` blocks stand in for edits to `tools`, and `clear_at` creates a turn-scoped reminder for text that should not persist. Most `system` or `tools` edits have such a form, and availability of each depends on the model.